Anthropic's August 2026 Claude in Chrome announcement stated that "Prompt injection remains a moving target." Prompt injection means hiding malicious instructions in content that an AI agent reads. Anthropic said its approach defends against current attacks, but that its safeguards also need to stay ahead of attackers' evolving methods. With each model release, it said, it continues to invest in more sophisticated automated systems for attack discovery, red-teaming and building stronger classifiers.